Claude's Message Batches API sets three limits for each usage tier. A batch request is one part of a Message Batch.

| Tier | Requests per minute (RPM) | Batch requests in processing queue | Batch requests per batch |
| --- | --- | --- | --- |
| Start | 1,000 | 200,000 | 100,000 |
| Build | 2,000 | 300,000 | 100,000 |
| Scale | 4,000 | 500,000 | 100,000 |

Higher tiers raise the RPM and queue limits, while the per-batch maximum stays the same.